A travel itinerary company upgraded its Kubernetes nodes and moved its agent sandboxes to gVisor. A week later an engineer lists the sandbox pods and finds that some older ones still use the previous runtime. He suspects a failed migration.

This is expected in self-hosted Claude Managed Agents. After an install moves from `runc`, the standard container runtime, to gVisor or Kata, earlier sessions still run under `runc`. Commands in those sessions continue to share the node's kernel.

To end them, he takes two steps in order. First he copies out any files that the team needs, such as draft itineraries that the agents produced. Then he archives the sessions. The order matters because archiving a session deletes its `/workspace` volume, so anything worth keeping has to be copied before the archive step.